Two situations lead to a retry in the Zoom plugin's reconnection example: the socket emits `close`, or the attempt to connect throws. A socket `error` event is only logged and schedules nothing. Every attempt begins by requesting a new access token, and `reconnectAttempts` returns to 0 once `open` fires. This is how `ReconnectingWebSocket` behaves in `connection.md`, the plugin's WebSocket guide in anthropics/knowledge-work-plugins. Shortened, its `connect()` method looks like this:

```javascript
async connect() {
  try {
    const token = await getAccessToken(
      this.config.accountId,
      this.config.clientId,
      this.config.clientSecret
    );
    // ...
  } catch (error) {
    console.error('Connection failed:', error.message);
    this.scheduleReconnect();
  }
}
```